**Trimming a service file without removing the wrong lines**

Rafael, a platform developer at an insurance startup, likes short systemd files and is tempted to delete the lines he doesn't recognize from the unit that launches his Claude Code self-hosted runner. His runner runs directly on a Linux VM under the runner egress rule, the outbound rule that confines it to the self-hosted Agent Proxy (public beta).

Under that rule, the runner should be started with the example runner unit, the sample systemd unit for a runner on a VM, and these lines must stay:

- `RestrictAddressFamilies`
- the `SystemCall*` lines
- `TemporaryFileSystem=/run:ro`

The last one, together with `PrivateTmp=yes`, hides the host's sockets under `/run` and `/tmp` from the runner's user. Rafael leaves all of them in place.